**Any hard numbers from an actual Lighthouse deployment?**

Anthropic's case study on Carta Healthcare gives figures for one large health system that abstracts over 22,000 surgical cases annually across 14 hospitals. Lighthouse is Carta's Claude-powered platform for abstraction, the extraction of clinical registry answers from medical records. At this health system, time per routine case dropped from 30 minutes to 15-22 minutes. Complex cases, which used to take five or six hours, dropped to 90 minutes. Annual time savings reached between 3,667 and 6,050 hours. Inter-rater Reliability, the data quality measure the case study reports, was consistently at 99%. These results describe that one health system.